**Branches in a cloud scheduled task run**

A run of a Claude Code cloud scheduled task (a research-preview feature, formerly called routines) begins from a fresh clone of your default branch. It pushes to a `claude/` branch unless your prompt names another branch. One exception changes the starting point: when a GitHub pull request event triggers the run, the pull request's repository starts from the pull request's head commit rather than the default branch. That exception applies as long as the repository is the first one in the scheduled task.